**Summarizing long content and many documents**

Evaluating a summary can be a balance of art, subjectivity, and the right approach, in the words of the Capabilities README in anthropics/claude-cookbooks. One guide there takes up that evaluation problem together with the production side: multi-shot, domain-based, and chunking methods, plus strategies for long-form content and for working across several documents. Its subject is how Claude summarizes and synthesizes information drawn from multiple sources, and its title is "Summarization with Claude".